# Glossary: storage and encryption terms for organization webhooks

These entries apply to organization webhooks, a beta on the Claude API that is managed through the Admin API with the header `anthropic-beta: webhooks-2026-10-07`.

**Organization webhook endpoint.** A URL that receives events about your organization, stored together with fields such as `name`, `description` and `enabled_events`. An organization can hold at most 32, and a request that would go beyond that returns a `400`.

**Default workspace.** The workspace where Anthropic keeps the organization's endpoints. Its encryption setup therefore decides whether your own key touches them. An organization that has no default workspace receives a `400` from these requests.

**Customer-managed encryption key.** A key held in your key management service (KMS). When the default workspace uses one, Anthropic applies it to three endpoint values: `name`, `description` and the signing secret. The remaining fields, `url` among them, aren't encrypted with it.

**Signing secret.** The value your receiver uses to verify each delivery's signature. Two requests encrypt it with your key: creating the endpoint, and replacing the secret through `POST /v1/organizations/webhooks/{webhook_endpoint_id}/regenerate_signing_secret`. The old secret stops working as soon as it is replaced.

**Update.** A `POST /v1/organizations/webhooks/{webhook_endpoint_id}` request. Any update encrypts `name` and `description` with your key, whichever field it changes, just as creation does. The signing secret is not among the values an update encrypts.

**Dependent endpoint.** An endpoint with at least one value under your key. Partial coverage counts in full: an endpoint whose `name` and `description` moved in an update depends on the key even if its secret did not move. For as long as Anthropic can't use the key, deliveries to that endpoint fail, whatever the event type.